# Telling `/add-dir` from an SDK request when a directory is added (TypeScript Agent SDK)

Running `/add-dir` produces a hook input whose `source` is `"slash_command"`, whereas adding a directory through the SDK control request produces `"register_repo_root"`. In both cases the TypeScript Agent SDK reports the added location in `directory` as an absolute path, not a relative one. The event that carries these two fields is `"DirectoryAdded"`, typed as `DirectoryAddedHookInput`.

```typescript
function logAdded(input: DirectoryAddedHookInput) {
  const via = input.source === "slash_command" ? "/add-dir" : "SDK control request";
  console.log(input.directory, via);
}
```